A security lead has rolled out Claude Code from a sample configuration and now wants it stricter: local session data kept for less time, and no network access at all for the commands Claude runs.

The HIPAA settings example in the anthropics/claude-code repository, `examples/settings/settings-hipaa.json`, favors a working developer setup over the tightest possible one, so its README lists optional ways to tighten it. Two fit here. First, set `cleanupPeriodDays`, the retention period for local session data, lower than the shipped 30 days, for example `7`. Second, empty `sandbox.network.allowedDomains`, the list of hosts that sandboxed commands may reach, so that they reach no host.

The second change has a cost: `git` against the organization's Git host and package installs then fail inside the sandbox. The file is a sample starting point, and the organization decides what its own environment needs.